A hand-written executor for `browser_toolset_20260801`, the Claude API's browser use tool, is the code that performs Claude's browser calls in place of the SDK's toolset class. Claude often sends several calls in one turn. The executor runs them in the order given and puts one `tool_result` for each call into the next `user` message. The count must match: a single unanswered call gets the next request rejected. Calls that were skipped because an earlier action failed still need their own result.